**Deployment requirements for a Zoom webhook endpoint**

The deployment requirements in the partner-built Zoom plugin's webhook server example are five conditions that a deployed Zoom webhook endpoint must meet. It must use HTTPS, because Zoom only sends to HTTPS endpoints. Its URL must be publicly accessible. It needs TLS 1.2+ with a valid certificate from a Certificate Authority (CA). It must be addressed by a fully qualified domain name (FQDN) rather than an IP address. Finally, it must respond within 3 seconds.